Prompt cache settings ranked the same way on both Fable models when Anthropic ran a 5-issue triage session with 45-minute pauses. Mean cost per session, in USD:

| Setting | Claude Fable 5.2 | Claude Fable 5.1 |
| --- | --- | --- |
| 1-hour cache | $0.53 | $0.59 |
| 5-minute cache with keep-alive | $0.65 | $0.71 |
| Plain 5-minute cache | $1.43 | $1.68 |

Keep-alive means resending the unchanged prefix with `max_tokens: 0` every 4 minutes. Its row excludes sessions that lost keep-alive requests.